**For the Introduction in the NIH/FDA protocol template, my understanding is that it stays fairly short and I can point readers to the Investigator's Brochure for detail. True?**

True. The NIH/FDA clinical trial protocol template in the `clinical-trial-protocol` skill of Anthropic's `anthropics/healthcare` repository says Section 2, Introduction, should be a brief overview, for example approximately 3-7 pages, covering relevant background information and the rationale for the clinical trial. Referring to the Investigator's Brochure (IB) for more detail is also appropriate. Placement matters as well: no text is to be entered directly under the Section 2 heading. The content goes under its subsections, such as 2.1 Study Rationale and 2.2 Background.